The beta `server-side-fallback-2026-07-01` gives each fallback attempt on the Claude API its `thinking`, `speed`, `output_config.effort` and `output_config.task_budget` from the first place that applies:

1. the value on the `fallbacks` entry,
2. the request's value, if the fallback model supports it,
3. the fallback model's default, with no error.

An entry value of `null` skips step 2, so the default takes effect. `max_tokens` is the exception: `null` there counts as not set.